**How to run a thematic sweep with the idea-generation skill**

A thematic sweep researches one investment theme and identifies the companies that benefit from it. The idea-generation skill in the market-researcher plugin of Anthropic's anthropics/financial-services repository supports this task, alongside searching for new ideas and running screens.

**Start the skill.** Use one of its trigger phrases. These include "find ideas", "new ideas", "idea generation", "screen for", "stock screen", "what looks interesting" and "pitch me something".

**Answer the opening questions.** The skill directs Claude to ask for six parameters first. Be ready to give a direction (long ideas, short ideas or both), a market cap range (large, mid, small or micro), a sector (a specific one or cross-sector), a style (value, growth, quality, special situation or event-driven), a geography (US, international or global) and a theme. AI, reshoring and aging demographics are the sample themes that the skill names.

**Follow the five parts of the sweep.**

1. State the thesis. The skill's own example is "AI infrastructure spending accelerates through 2026".
2. Map the value chain, sorting the companies that gain directly from those that gain indirectly.
3. Distinguish pure-play exposure, where a company's business centers on the theme, from diversified exposure, where the theme is one part of a wider business.
4. Judge which names are already "priced in", meaning that their share prices reflect the theme, and which are under-appreciated.
5. Search for second-order beneficiaries, the companies that the market has not yet connected to the theme.